**I'm fairly new to the Claude API and writing my first chat program in Rust. I added the compaction beta header, but is that all it takes? A full request would help me a lot.**

The header is one of two parts. You also have to set context management on the request and add a compact edit to it, of type `BetaCompact20260112Edit`. Compaction is in beta, so the call goes through `client.beta().messages()` with the beta types. Here is a complete request to Claude Opus 5.6 with the Rust SDK:

```rust
use anthropic::Client;
use anthropic::types::beta::messages::{
    BetaCompact20260112Edit, BetaContextManagementConfig, BetaMessageParam, MessageCreateParams,
};

let client = Client::from_env()?;
let params = MessageCreateParams::new("claude-opus-5-6", [BetaMessageParam::user("Hello")], 16000)
    .add_beta("compact-2026-01-12")
    .context_management(BetaContextManagementConfig::new().add_edit(BetaCompact20260112Edit::new()));
let message = client.beta().messages().create(&params).await?;
```

The `16000` is `max_tokens`. Run the code inside an async function, since the SDK is async only.